**Incident review: an accepted message batch in which every request failed**

*What happened.* A company holds two organizations, one on the Claude API and one on Claude Platform on AWS. It created its end customers' user profiles (the records whose `uprof_` IDs attribute requests to a customer) in the AWS organization. A nightly job then used a credential from the Claude API organization to submit a Message Batches job, with a customer's ID in the `anthropic-user-profile-id` header. The batch was created without complaint. Each request in it came back as an `errored` result containing an `invalid_request_error`.

*Why creation succeeded.* When a batch is created, only the format of the ID is checked, unless the workspace has a user profile attached. This ID was well formed and the workspace had no attached profile, so the remaining check was applied later, to each request.

*Root cause.* Outside Microsoft Foundry, the check can fail when the request and the profile come from different organizations. Common ownership does not change that. An ordinary Messages request would have exposed the problem at once: the Claude API checks the ID on every request and answers a failed check with a `400` error of type `invalid_request_error`. Claude Platform on AWS, Claude Models on Google Cloud (Anthropic managed), and Microsoft Foundry deployments hosted on Anthropic do the same.

*Actions.*
1. The team asked its Anthropic account team to have the AWS organization share its user profiles with the Claude API organization.
2. The job now inspects batch results for `errored` entries instead of treating creation as success.
3. The team considered attaching a profile to the workspace by setting `user_profile_id` in Update Workspace. It declined, because every inference request through the workspace would then need that one ID, with any other ID or a missing ID rejected, and this workspace serves many customers.